Someone who drafts and researches in a chat app and also wants help with code in the terminal does not need two subscriptions. An individual Pro, Max, or Ultra plan covers both jobs. Writing, research, and analysis happen in Claude on the web, desktop, or mobile. Handing off complex programming work from a terminal or supported IDE, without giving up transparency or control, is the role of Claude Code, Anthropic's coding tool that gives direct access to Claude models in those environments.